An engineer evaluating AI site builders asks what actually produces the pages when a customer types a description. In Hostinger Horizons, Hostinger's website and web app builder, the answer is Claude, Anthropic's model family, which powers the core of the product. According to Anthropic's case study, Claude interprets the user's description and generates a website from a single API call, meaning one request sent to the model. That output includes the codebase, the layouts, professional copy, and SEO structure, the arrangement that prepares a site for search engines. Hostinger had been looking for technology that could produce these pieces, including conversion-optimized layouts and functional code, from a single interaction, and Claude fills that role in Horizons.